**Giving several active users access on Claude Enterprise**

If three people on a team all actively need Claude, each of them should be assigned a seat of their own on the Claude Enterprise plan. Passing one seat around among the three is not what the feature for moving seats was built to do. Ordinary staffing events are the intended use: someone joins, someone leaves, or someone changes roles. Those are the cases for reassigning a seat.